Claude Science is listed in Anthropic's Claude Science product guide as best for end-to-end research analysis with full provenance, covering literature, pipelines, figures and writeup. The guide's example task reads: "Run QC and clustering on this scRNA-seq dataset, show me the UMAP, then subset to immune cells and redo the marker analysis." In that request, QC is quality control, scRNA-seq is single-cell RNA sequencing, and a UMAP is a low-dimensional plot of the data.